**Q: I'm in-house and keep struggling to pick outside counsel. Someone mentioned a Claude connector for that, but do I have to belong to a club to use it?**

A: The connector is TopCounsel, from the in-house counsel community The L Suite, and it helps any in-house counsel find outside counsel for a specific matter using The L Suite's proprietary dataset and ranking algorithm. The L Suite's other MCP connector, Lloyd, is the one for members: it lets them connect Claude with the Braintrust member platform. Anthropic's article "Claude for the legal industry" lists both under expert networks and skills, along with Lawve AI, a curated library of legal AI skills written by practicing lawyers, in-house counsel and legal technologists and searchable from inside Claude.